Dana types up a results file for her skill by hand, opens it in the viewer, and sees blanks and zeros where her scores should be. The JSON is valid, so the cause is not obvious.

The skill-creator viewer, part of the skill-creator skill in Anthropic's claude-plugins-official repository, reads the field names of `benchmark.json` exactly. Its schemas reference names two mistakes that produce empty or zero values: writing `config` instead of `configuration`, and putting `pass_rate` at the top level of a run instead of nesting it under `result`.

Dana made both. The corrected part of each run looks like this:

```json
{
  "configuration": "with_skill",
  "result": {
    "pass_rate": 0.85
  }
}
```

For this reason the reference instructs: "Always reference this schema when generating benchmark.json manually."